Two checks apply to a downloaded copy of an eligibility list file: its length should match `file.size_bytes` on the version, and its SHA-256 should match `file.sha256`. A mismatch in either value means fetching the file once more. The file comes from the `content` path of the version, available solely to platforms with Anthropic's approval:

```
GET /v1/user_profiles/eligibility_lists/{eligibility_list_id}/content
```

This is the Download Eligibility List endpoint in the beta User Profiles API of the Claude API.